**What is `client.beta` for?**

*Autocomplete shows a `beta` property on my Anthropic Python SDK client. Does calling through it turn on all the new Claude API features at once?*

No, each feature is enabled individually. Beta features let you try new functionality and give early feedback, and the `beta` property is how you reach most of them. To enable a particular one, add its beta header, the string that identifies the feature, to the `betas` field when you create a message:

```python
response = client.beta.messages.create(
    model="claude-opus-5-6",
    max_tokens=1024,
    messages=[{"role": "user", "content": "Hello, Claude"}],
    betas=["context-management-2025-06-27"],
)
```

This request enables context editing. For another beta feature, put that feature's own header in the `betas` list.